**Fetching Anthropic's review cases from a shell**

To see from a terminal which cases Anthropic has opened about flagged messages, set `ANTHROPIC_API_KEY` to an Admin API key that holds the `read:compliance_review_cases` scope. Send that key as a bearer token in the `Authorization` header, add `anthropic-version: 2026-10-21`, and make a GET request to the path `/v1/compliance/review/cases` on `api.anthropic.com`. Open and closed cases both come back unless `status` is set. This beta Claude API endpoint is named List Review Cases.

```bash
curl https://api.anthropic.com/v1/compliance/review/cases \
    -H 'anthropic-version: 2026-10-21' \
    -H "Authorization: Bearer $ANTHROPIC_API_KEY"
```